Java developers who prefer an `if` statement to `Optional` chaining have a second way to narrow Claude API response blocks. One method reports with a boolean whether the `ContentBlock` is a given variant, and a companion method returns the block as that variant. The companion carries a risk: called on a block of a different variant, such as a text block, it throws. For thinking blocks the check is `isThinking()` and the unwrap is `asThinking()`.

```java
if (block.isThinking()) {
    System.out.println("[thinking] " + block.asThinking().thinking());
}
```